**Q: Our token service runs several replicas behind a proxy. How should we design Claude Linked billing refreshes so we don't break customers' connections?**

The goal is never to send a used refresh token late, since in Linked billing (Claude Platform OAuth beta) a resend more than 30 seconds after first use ends the connection. Three practices cover it:

- Disable automatic retries for the refresh request, both in your HTTP client and in any proxy.
- Refresh from one service, with one refresh at a time per customer. Replicas share a lock, held from the moment a customer's stored tokens are read until the new ones are stored.
- Save the new refresh token before you start using the new access token.